Comfortable in several languages, a school district developer named Andre is about to start a local tool that teachers will use from Claude Desktop. His worry is the support queue: he doesn't want to walk teachers through installing a runtime first.

For the server inside an MCP Bundle (MCPB), the `.mcpb` package that Claude Desktop installs in one click, Node.js is strongly recommended. It is included with Claude Desktop on macOS and Windows, so users need no separate runtime. It also offers the best compatibility and reliability with Claude Desktop, and it has extensive MCP SDK support. The language should be chosen before building starts, so Andre picks Node.js now, builds a stdio MCP server with the MCP SDK package `@modelcontextprotocol/sdk`, and packs it into a `.mcpb` file for the teachers.